Control is what the words "customer-managed" refer to in customer-managed encryption keys (CMEK). Anthropic uses a CMEK key to encrypt certain data at rest that Claude stores, yet the key remains under the control of the customer who created it in AWS KMS, Google Cloud KMS, or Azure Key Vault. That control gives the customer three abilities: auditing the key's use, rotating the key, and removing Anthropic's access to it.